Short-lived tokens can replace a stored key for Claude API calls from CI pipelines, servers, and clusters, provided the host vouches for the code. Vouching here means that an identity provider hands the workload a signed token stating its identity. Without that token, the fallback is a Developer API key, a secret you create and send with each request. With it, the method to choose is Workload Identity Federation (WIF).